A software company's support team has built an agent on the Claude API that investigates bug reports over several rounds of tool calls. The team lead wants to move the whole thing to half-price asynchronous processing, and many of the reports turn out to be duplicates or simple questions anyway.

The Batch API, which processes a set of requests within 24 hours at 50% off every token, cannot host the full investigation. Its requests are single-shot, with no mid-batch tool loop. The natural fit is the step before the agent: an initial classification or triage pass that gives every report a fast read and decides which ones need the agent at all.

In Anthropic's Python SDK, the team submits one short triage request per report with `client.messages.batches.create`, collects the answers from `client.messages.batches.results(batch.id)` after `processing_status` reaches `"ended"`, and sends only the flagged reports through the tool-using agent.